**Cheat sheet: which client options are "credentials"?**

*We run Claude from Python, TypeScript and C#. I'm writing a lint rule for API version `2026-10-21` and need the exact names that conflict with each other.*

Each SDK has its own set, and a client holds just one member of that set:

| SDK | Credential options |
|---|---|
| Python `anthropic` v2 | `api_key`, `auth_token`, `credentials`, `config`, `profile` |
| TypeScript `@anthropic-ai/sdk` v1 | `apiKey`, `authToken`, `credentials`, `config`, `profile` |
| C# `Anthropic` v13 | `ApiKey`, `AuthToken`, `ClientOptions.Credentials` |

Note that `config` and `profile` count in Python and TypeScript, so pairing `profile` with an API key is a conflict just as pairing a key with a token is. The C# list has three entries, while the other two have five.